**Finding out who shared a skill or plugin, and with whom**

An admin of a Claude organization may want to trace a share: the person who shared a skill or plugin, the recipients, and whether it went to individual colleagues (peer-to-peer), to a group, or, for skills only, across the organization. The contents of the shared item won't be in the audit log, which records just the fact of the share. The record itself is in the audit log and the Compliance API, where skill sharing events appear as `role_assignment` events.